**Adding a desktop extension from a file you received**

Someone who has been handed an `.mcpb` file has a choice of routes into Claude Desktop. From inside the app, the path is **Settings > Extensions > Advanced settings > Install Extension…**, followed by picking the file. Dropping the file onto the Claude Desktop window also works, as does double-clicking it. All three actions install the MCP Bundle, which is a local MCP server packaged as a desktop extension.